**If I've turned Chrome on by default in Claude Code, how do I launch one session without it? And which wins, the flag or the config?**

The flag wins. Both `--chrome` and `--no-chrome` take precedence over the `claudeInChromeDefaultEnabled` key in `~/.claude.json`, and the override lasts for one interactive session. With the key set to `true`, this command starts a session with Chrome integration off:

```bash
claude --no-chrome
```

The override works in the other direction too. If the key is `false`, `claude --chrome` turns Chrome integration on for that one interactive session.